**How an intent.md begins**

An `intent.md`, the Markdown proto-spec in Anthropic's AI-native SDLC playbook, begins with the originator describing the problem to Claude in their own words. No formal language is required. The originator may say what they cannot do today, who is affected by the idea, what better looks like, or what is out of scope. The two then brainstorm until the idea is concrete, with Claude asking the questions an analyst would ask: scope, users, constraints, and what success looks like.